A market researcher works in one project every week, yet her administrator notices chats in it that nobody has touched for months, well past the 30 days he configured. Nothing is broken. In Claude Desktop on third-party (3P) 20.10192.0 or later, automatic deletion of idle sessions keeps a project's chats and tasks until nobody has used the project for the retention period. The app then deletes them and keeps the project itself.

Each period applies on its own. `chatSessionRetentionDays` governs the project's chats and `taskSessionRetentionDays` governs its tasks, so with 30 days for chats and 90 for tasks, the chats go first.

Devices on versions before 20.10192.0 behave differently. There the app deletes each chat and task by its own idle time, even while the project is in active use. Deleted sessions can't be recovered.